**Which Claude Code telemetry event fires when someone sends a prompt?**

That is `claude_code.user_prompt`, one of the events Claude Code exports over OpenTelemetry logs/events once telemetry is enabled and `OTEL_LOGS_EXPORTER` is configured. Its `event.name` attribute is `"user_prompt"`. It is logged whenever a prompt is submitted, and that includes turns Claude Code starts on its own, so a count of these events is not purely a count of human submissions.

Alongside the standard attributes, each event has `event.timestamp` in ISO 8601 format, `event.sequence` (an ordering counter that runs per Claude Code process, not per session), and `prompt_length`, which is the length of the prompt.

```bash
export CLAUDE_CODE_ENABLE_TELEMETRY=1
export OTEL_LOGS_EXPORTER=otlp
```